An engineering manager at a game studio wants a short report showing who administers a Workspace. Before asking a teammate to script it, she wants to know what the Claude API reports about each person.

The List Workspace Members endpoint returns the members in a `data` array. In an example 200 response, one entry looks like this:

```json
{
  "type": "workspace_member",
  "user_id": "user_01WxYzAbCdEfGhJkMnPqRsTu",
  "workspace_id": "wrkspc_01AbCdEfGhJkLmNpQrStUvWx",
  "workspace_role": "workspace_admin"
}
```

The entry has `type` set to `"workspace_member"`, a `user_id` for the person, a `workspace_id` for the Workspace, and a `workspace_role`, here `workspace_admin`. For her report, the script can loop over `data`, keep the entries whose `workspace_role` is `workspace_admin`, and print the `user_id` of each. If the Workspace spans several pages, the script reads all of them before filtering.